**Q:** My scheduled task's permission mode is **Manually approve**, so even after Claude Desktop moves it to our Claude Enterprise cloud, it can't edit my files until I say yes. Correct?

**A:** That isn't correct for a moved task. Once Claude Desktop has moved a scheduled task to run in the Claude Enterprise cloud, each run reads files, changes files and runs commands on files in the task's folders without waiting for anyone's approval, whatever permission mode the task has. Deletion is the exception: a run deletes files in those folders only after a person approves. Claude Desktop can make this move for Claude tab tasks that are on when you can run tasks in the cloud, unless your organization has the HIPAA configuration applied.